**Q: My Claude subscription lets me authenticate with an OAuth token. Doesn't that mean the plan's usage is mine to spend in any software, or to lend to a friend?**

It does not. Claude's subscription plans (Free, Pro, Max, Ultra, Team, Enterprise) let subscribers authenticate using OAuth tokens or other methods, but two conditions apply. A subscription plan can only be used by subscribers. The usage included in a plan is also designed to support ordinary use of native Anthropic applications, including the Claude web, desktop, and mobile applications and Claude Code. For third-party software, the preferred route is API key authentication through Claude Console or a supported cloud provider, or linked billing in apps that offer it.